A subdirectory `REVIEW.md` adds checks to Claude Code's Code Review for changes under that subdirectory, on top of the root `REVIEW.md`. This works on a protected branch and in most subdirectories, though not all. Protect the default branch before relying on such a file.

```text
your-repo/
├── REVIEW.md            # Root file
├── services/
│   └── billing/
│       └── REVIEW.md    # Adds checks for changes under services/billing/
└── src/
```